**Worked example: three event payloads from a Claude Managed Agents session**

Some events in a Claude Managed Agents session carry metadata beyond a change of status. This example reads three of them.

**1. A model request finishes.** The `span.model_request_end` event looks like this:

```json
{
  "type": "span.model_request_end",
  "id": "sevt_456",
  "is_error": false,
  "model_request_start_id": "sevt_123",
  "model_usage": {
    "cache_creation_input_tokens": 0,
    "cache_read_input_tokens": 6656,
    "input_tokens": 3571,
    "output_tokens": 727
  },
  "processed_at": "2026-04-07T04:11:32.189Z"
}
```

The `model_usage` object exists for cost tracking and efficiency analysis. Here the request read 6656 tokens from cache, created no cache tokens, and shows 3571 input tokens and 727 output tokens. Alongside it, `is_error` is `false`, `model_request_start_id` is `sevt_123`, and `processed_at` gives a timestamp.

**2. The history is compacted.** When the conversation history has been summarized so that it fits the context, the session emits `agent.thread_context_compacted`. The event includes `pre_compaction_tokens`, which tells you how much was squeezed. Logging it next to the `model_usage` values shows where in the run the summary happened.

**3. The session goes idle.** A `session.status_idle` event explains itself through `stop_reason`:

```json
{
  "id": "sevt_456",
  "processed_at": "2026-04-07T04:27:43.197Z",
  "stop_reason": {
    "event_ids": [
      "sevt_123"
    ],
    "type": "requires_action"
  },
  "type": "status_idle"
}
```

The `stop_reason` field says why the session stopped and what kind of action the user has to take. In this payload the type is `requires_action`, meaning the session is blocked on a response such as `user.custom_tool_result` or `user.tool_confirmation`, and `event_ids` lists `sevt_123`.

After the run, leave the session in place. It remains available as a debugging record in the Console session viewer.